# Local Network Access and Device Policy in the Claude Desktop Built-in Browser

Claude Desktop includes a built-in browser, and version v4.4212.0, released on 2026-10-29 with Claude Code 2.1.309 bundled, changed how that browser treats local connections and device policy. The preceding release, v4.29.0 of 2026-10-27, had bundled the same Claude Code version.

**The per-site setting.** Version v4.4212.0 added "Local network access" to the browser's menu. The choice is made site by site, and the user gets a question the first time a site tries such a connection. The setting was added for two kinds of page: sign-in pages that check a desktop agent such as Okta Verify, and sites that talk to devices on the user's network.

**Third-party (3P) deployments.** The same release brought the setting to the built-in browser (`builtinBrowserEnabled`) in 3P deployments. There the user is asked whether to allow access when an https site first tries to reach an app on the computer or a device on the network. Administrators have one limit to keep in mind: `builtinBrowserBlockedDomains` can block devices, but it cannot block local apps.

**Two sources of policy.** An organization can hold managed settings in the claude.ai admin console and also in a device's Claude Code managed settings, meaning `managed-settings.json` or its MDM or HKLM policy. Version v4.4212.0 made the device's values for `disableBrowserExternalNavigation` and `browserExternalPageTools` apply even when the admin console also has managed settings. For Code sessions, the release gave `remoteControlAtStartup: false` the same treatment, so that value on a device applies regardless of whether console settings exist.